Diego is preparing a meetup demo of Claude answering questions about a document, but his own files are messy exports that he hasn't cleaned yet. He wants a ready-made text for checking the pipeline end to end tonight.

The Claude Cookbook notebook "RAG pipeline with LlamaIndex" (March 1, 2024), a basic Python pipeline for document retrieval and question answering with Claude Opus 5.5, uses a Paul Graham essay as its sample data. It creates a folder and fetches the file with `wget` from the run-llama/llama_index GitHub repository:

```python
!mkdir -p 'data/paul_graham/'
!wget 'https://raw.githubusercontent.com/run-llama/llama_index/main/docs/examples/data/paul_graham/paul_graham_essay.txt' -O 'data/paul_graham/paul_graham_essay.txt'
```

The essay is saved as `data/paul_graham/paul_graham_essay.txt`. In the notebook's recorded run on March 8, 2024, the download was a plain text file of 75042 bytes. The `data/paul_graham` folder is the one that the loading step reads next.